**Annotated timeline: one afternoon with a Claude API spreadsheet helper**

The helper uses prompt caching, which lets a Claude API call read the unchanged start of the prompt (the prefix) from a cache. Four kinds of change can restart that cache: a different model, different tools, a changed request setting, and an edit to anything already sent. This session shows where the application met them.

**Opening turns.** The user uploads a budget and asks questions. Model, tools and settings stay put, and each call only appends messages, so nothing threatens the cache.

**The user asks for answers in Spanish.** The application rewrites `system`. That alters content sent earlier and can restart the cache. A mid-conversation system message would have delivered the same instruction by adding to the history.

**The user clicks "think harder".** The application raises the top-level effort setting for the rest of the session. This is a request setting, so the cache can restart again. Per-message effort is the append-only form.

**The history passes the application's size limit.** From here the client drops the oldest exchange before every call, which restarts the cache on every turn. Context editing, which clears older content on the server, and server-side compaction, which summarizes it, restart the cache only on the turns where they clear or summarize.

**Afterwards.** The developer checks each suspicion against the usage data from the session's calls, because reading the code cannot prove that a call hit the cache. One dip in cache reads matches none of the events above. For a drop with no visible cause, Cache Diagnostics shows what changed.